**Q: So confused. My Console shows plenty of credit from my Claude Max plan, but when I start Claude Code against that organization it says my balance is too low. Is this a bug?**

That's expected. The monthly API credits included with Claude Max, Ultra, and Team plans cover the Claude API, Claude Managed Agents, the Claude Agent SDK, and playground, but not Claude Code. When an organization holds nothing except those credits and sends a request they don't cover, such as a Claude Code session, Claude Code shows:

```text
Credit balance too low · Add funds: https://platform.claude.com/spending/billing
```

The link leads to the Claude Console Billing page, where you can add funds to the organization.